**Removing a Plugin and all of its versions for good**

An administrator in claude.ai can delete a Plugin outright, which takes all of its versions with it and is permanent. A Claude Enterprise organization without HIPAA readiness enabled can get exactly that result from code through the Claude API. The request uses the HTTP `DELETE` method on the path `/v1/organizations/plugins/{plugin_id}`, and it applies to Plugins in a `manual` marketplace. This operation belongs to the Plugins API and is called Delete Plugin.